**Q: I figured I could list our live OAuth connections by subtracting the revoked events from the granted events in the Claude compliance feed. Will that work?**

Not reliably, because not every revocation is recorded. In the Claude Compliance API's feed (`GET /v1/compliance/activities`), `platform_oauth_connection_granted` records an organization member approving an OAuth app's request to connect, which creates a new OAuth connection. `platform_oauth_connection_revoked` records that this consent was revoked, so the app can no longer get new tokens through it.

The gap is in who revokes. When the app itself revokes the connection, or the organization that registered the app does, the revocation is recorded only in that registering organization, if it's recorded at all. A grant with no matching revocation in your feed therefore doesn't prove that the connection is still active.